A Windows developer modernizing a warehouse program wants the final HTML report and the proof that the new code matches the old, but typing `python3` in his terminal finds nothing. Anthropic's code-modernization plugin for Claude Code needs Python 3.8 or newer for its map, extract-rules, verify and report steps. Without it, the dependency scripts, the shard builder, the proof scripts and the HTML report can't run.

The plugin's `modernize-preflight` command checks for it in Check 2, its review of analysis tooling. It notes that on Windows the interpreter may be `python` or `py -3`, and says to use whichever one runs Python 3 wherever a command says `python3`. If no suitable version is present, Claude is told to give the platform's install one-liner.